Six weeks after a translation tool for comic books went live, its developer sorts the company's Amazon S3 bucket by age and finds encrypted data from well over a month ago. The first guess is that deletion has broken.

Leftovers alone don't show a fault. The workspace runs on Claude Platform with Enterprise Frontier Safeguards (EFS), a beta offering, and the bucket holds Sealed Safety Data: prompts, responses, and model reasoning encrypted in Anthropic's format. The retention period, the limited time this data stays after a request is sent, is up to 28 days. Anthropic deletes an object from the S3 bucket once everything in it is past that period. However, old versions and some objects stay longer. The developer should expect the bucket to hold some Sealed Safety Data beyond the end of the retention period.